**`json.loads(text.strip())` and `text.strip()` for cleaning Claude's output**

These two Python expressions tidy the text returned by the prefill-plus-stop-sequence technique, in which the start of Claude's reply is supplied and generation is halted at a closing delimiter. The Claude Academy course "Claude with Amazon Bedrock" notes that the result might contain some newline characters.

```python
import json

# Parse as JSON to validate and format
parsed_data = json.loads(text.strip())

# Or just strip whitespace for other data types
clean_text = text.strip()
```

The first form suits JSON, since it parses and validates the data. The second suits other data types and only removes whitespace.